A freelancer is deploying a store assistant inside a large project folder whose parent directories hold coding instructions meant for developers. He wants neither those files nor any rewriting of staff messages to affect what the model reads.

The `make_options` function in `merchant_agent_sdk`, the Claude Agent SDK runtime for the merchant agent in Anthropic's anthropics/commerce-agents repository, covers both points. It stops the Claude Code CLI from loading any `CLAUDE.md` above the working directory, which keeps stray context out. It also sets `verbatim_prompts` and turns file mentions off, so the CLI sends user text to the model unchanged. The freelancer gets this by building his options through `make_options` rather than adding settings of his own.